**Making a Go tool parameter optional**

*My weather tool for Claude, written in Go, needs a city every time, but the temperature unit should be skippable and only ever celsius or fahrenheit. Is there an `optional` keyword for the tag?*

The documented approach is to leave `required` out. With the beta tool runner in the Claude Go SDK, a parameter is mandatory when its `jsonschema:` tag contains `required`. To limit the permitted values, repeat `enum=` once for each value in the same tag.

```go
type GetWeatherInput struct {
	Location string `json:"location" jsonschema:"required,description=City name"`
	Unit     string `json:"unit,omitempty" jsonschema:"enum=celsius,enum=fahrenheit,description=Temperature unit"`
}
```

`Location` is mandatory here. `Unit` has no `required`, carries `omitempty` in its `json:` tag, and is restricted to the two listed values.